Two teams at a media company wrote separate launch scripts that both hit a duplicate-name error when someone returns to an old session. One team's sessions fail instantly with only `exit 2`; the other's wait a while and then show `exit 1`. Beatriz, who supports both, wants to explain the difference.

Both scripts are `spawn-runner` hooks for Claude Code self-hosted environments (public beta, Team and Enterprise plans), which start one runner per session. When the workload already exists and the hook exits 1, the re-opened session changes from **Queued** to **Failed** after 10 such requests in a row. Exit 2 or higher makes it **Failed** right away. The spawn error in the **Activity** tab is the tail of the hook's stderr; the bare `exit` plus code appears only when the hook wrote nothing to stderr. Both teams should write an actionable message there and name workloads from `CLAUDE_RUNNER_ORDER_ID`.